**Q: The observation template is only for the teacher, but I'm guessing the `k12-lesson-plan-creation` skill still lays it out as printable pages and not as a Claude Doc. Right?**

Yes, that's correct. The skill's `rendering/claude-artifact.md`, in Anthropic's anthropics/k12-teacher-skills repository, makes the observation template Design pages because the teacher writes on it during class. Design pages are the US-Letter pages on the lesson's Design canvas, which the teacher edits in Claude and exports as a PDF to print. Two other situations also lead to Design pages. If Claude Docs functionality isn't available, every document in the lesson becomes Design pages. And whenever Claude is uncertain which format a document should take, the instruction is to go with Design pages.